The Claude Platform migration guides each target a specific model version, stated in the guide's title. For Claude Fable and Claude Mythos that version is 5.2. For Claude Opus and Claude Sonnet it is 5.6, and for Claude Haiku it is 5.5. The guides describe migrating to these models from previous Claude versions, so the numbers identify the destination of an upgrade.